**New here! Claude Managed Agents has subagents and also "dynamic workflows". What sort of job is the workflow one meant for?**

Jobs with a great many pieces. In a multiagent session (beta), the coordinator agent can spawn subagents from its roster, or it can start a workflow run. A run handles high-volume work better than a roster does. Typical cases are reviewing hundreds of documents, cross-checking many sources, and repeating the same step across many items.

A code change shows the dividing line: three reviewers from the roster can cover a modest change, while one that touches more files than they can handle calls for a run that gives each file to a reviewer. Write that trigger into the coordinator's `system` prompt, and give the session a budget when workflows are on.